After a merger, a workplace-tools admin has two Slack workspaces and wants Claude active in just one of them at first, with direct messages off. Claude Tag, which runs Claude in Slack, covers this under workspace pairing and restrictions at `claude.ai/admin-settings/claude-tag`. Those settings determine which Slack workspaces are paired, whether DMs are allowed, guest-channel behavior, which channels Claude can search, who can invoke Claude, whether Claude is on in each scope (a channel, a workspace, or the whole organization), and each scope's **Claude Tag version**. She pairs the one workspace and disallows DMs.

The plan can change what she sees: some Team plan organizations have a single on-or-off switch in place of the per-scope settings. Most controls need the Owner role or, on the Enterprise plan, the **Claude Tag Admin** permission.